Claude for Financial Services is Anthropic's offering that gives financial professionals AI assistance with research, analysis and documentation. Its users turn to Claude to complete research tasks, build financial models and create investment documentation. The solution works best for people who have to process large volumes of financial information and turn that material into analytical outputs.